Forwarding headers such as `Forwarded`, `X-Forwarded-*`, and `X-Real-IP` are stripped from requests by the proxy of an MCP tunnel in Claude Enterprise. `Cookie` and similar request headers are stripped as well, and the proxy inserts no forwarding headers of its own. `Host` does arrive, but it holds the host and port of the route's internal URL. An MCP server that assembles its public URL from `Host` or from forwarding headers needs the tunnel hostname set in its configuration.